MOIC and TWR are two performance metrics that are commonly requested and that alts platforms commonly do not return. When either is absent, Claude is instructed to say so and not to put TVPI, a different metric, in its place. More generally, an omitted metric reads "not available", an error-blocked one stays pending, and neither a guess nor a dash suggesting zero is acceptable. The rule is part of the `/alts-brief` skill in Anthropic's Claude for Financial Advisors plugin.